**Could I estimate study time by polling Claude Academy enrollments and watching `updated_at` tick forward?**

That approach won't work. `updated_at` on a Claude Academy enrollment doesn't change as a member goes through lessons unless the status changes. Someone can work through several lessons of a course with the status `in_progress` the whole time, and the timestamp stays where it was. Don't use it to measure activity.

No other field fills the gap: the enrollments that the Admin API returns don't include scores, quiz attempts, time spent, or progress through a course's lessons. What they do tell you is how far the member got in `status.type`, and whether they have the course's badge in `badge_issued_at`.